**If `docs.example.com` is in my Claude Managed Agents allowlist, can the agent also read `api.example.com`? It's the same company.**

It can't. In the `allowed_domains` and `blocked_domains` lists of the `web_search` and `web_fetch` tools, an entry matches its own host and the subdomains beneath it. It never reaches upward or sideways, so `docs.example.com` covers neither the sibling `api.example.com` nor the parent `example.com`.

`www.` gets no special handling. `www.example.com` is an ordinary subdomain that does not cover `example.com`, and the two count as different domains in a list. Listing the bare `example.com` covers all of these hosts at once. To stay narrower, list `docs.example.com` and `api.example.com` individually.

Capitalization makes no difference, since hostnames are compared case-insensitively: `Docs.Example.com` matches as `docs.example.com` does.